**Why is the listing call under beta? Must uploads and downloads follow?**

*Reviewing a TypeScript pull request for Claude Managed Agents. Every file call uses `client.beta.files`. Is that mandatory?*

Only the session-scoped list call has a reason to be there. Filtering by `scope_id` requires the `managed-agents-2026-04-01` header, and the list call uses the `beta` files namespace solely to pass it:

```ts
client.beta.files.list({
  scope_id: session.id,
  betas: ["managed-agents-2026-04-01"],
})
```

The `betas` option has to stay in that call, since `client.beta.files` does not add the header on its own. Upload and download work on `client.beta.files` and also on `client.files`, so the author could use either namespace for those two operations.